Checking a Canva layout for readable text, contrast, structure and alternatives is an audit that one skill in the Claude marketplace plugin Canva Design Skills - Automations.app performs. Automations.app built the plugin as twelve independent workflows for Canva design, and the one that carries out this layout audit is called canva-accessible-layout.